To identify an OAuth app for Zoom WebSocket subscriptions, an integration needs the app's identity and its secret. The Zoom plugin for Claude, a partner-built plugin in anthropics/knowledge-work-plugins, says in its websockets skill that a developer finds both by opening Zoom Marketplace, going to the OAuth app, and looking under App Credentials. The identity goes into the `.env` key `ZOOM_CLIENT_ID` and the secret into `ZOOM_CLIENT_SECRET`, and the skill marks each of them "Yes" for required.

```
ZOOM_CLIENT_ID
ZOOM_CLIENT_SECRET
```